Connected stores that have real-time inventory and associate tools earn 5-6 points for AI readiness, modern POS (point of sale) with basic store analytics earns 3-4, and legacy POS with limited connectivity earns 1-2. Supplier links follow a parallel scale: 5-6 for an open ecosystem with real-time supplier coordination, 3-4 when key partners are connected and there is some API access, and 1-2 for limited integrations and manual data exchange. In Anthropic's Enterprise AI Transformation Guide for Retail, these two rows of the readiness matrix are store technology readiness and vendor and partner ecosystem.